A call's permission outcome is something that a simple async tools client in Claude Managed Agents (beta, header `managed-agents-2026-04-01`) never inspects: it runs the custom tool as soon as the `agent.custom_tool_use` event arrives. Such a client should be used only with tools on the `always_allow` permission. A custom tool created through the API is on `always_allow` by default, so it meets that condition unless its permission is set to something else.